**Finding out why a Claude Tag Bundle Plugin update failed**

The HTTP status alone does not tell apart the failures of the Claude API's beta Update Bundle Plugins method, since several of its codes share status 400 and several share 403. General HTTP errors of the Claude API are possible too. For the method's own failures, such as `api_key_scope_missing`, the code to read sits in the response body under `error.details.error_code`.